**Code review: a Python script that silences Claude in a Slack channel**

The pull request describes its aim as "make sure Claude never answers in this channel again" and uses the Claude Tag API (beta, Claude Enterprise only):

```python
client = anthropic.Anthropic()

deleted = client.beta.organization.claude_tag.slack_channels.delete(
    "slch_011CZkZmRt4vNq8sHbYw2KdX"
)

print(deleted.slack_channel_id)
```

**The call itself is right.** It removes the channel from Claude Tag, given an Enterprise Admin API key in `ANTHROPIC_API_KEY`. The response has the type `slack_channel_deleted`, and both `slack_channel_id` and `id` carry the `slch_` ID, so the print statement shows which channel went.

**The operation doesn't match the aim.** Removal suits a retired channel, or one whose sessions or memory nobody needs. Keeping Claude out is done by changing the channel's settings to turn Claude off. A channel reset is the third option, for clearing settings while preserving sessions and memory.

**No inheritance check precedes the delete.** If removal is still wanted and Claude must stay off, first call List Slack Workspaces with `include_inherited` set to `true`. Ports to other SDKs should spell it `includeInherited` in Java and PHP and `IncludeInherited` in C# and Go. When the channel's workspace shows `enabled` as `true`, deleting would switch Claude back on, and the script should leave the channel alone.

**Enterprise Grid isn't handled.** For a channel shared across an Enterprise Grid, the workspace check can't be relied on by itself. Such a channel should be kept, with Claude limited in it.

Changes requested: replace the delete with a settings change.